**Installing claude-for-msft-365-install**

The `claude-for-msft-365-install` plugin, Anthropic's admin tooling for connecting the Claude Office add-in to an organization's own cloud, is installed with two commands. The first adds the `anthropics/financial-services` marketplace, and the second installs the plugin from it:

```bash
claude plugin marketplace add anthropics/financial-services
claude plugin install claude-for-msft-365-install@claude-for-financial-services
```

After both commands have run, the admin enters `/claude-for-msft-365-install:setup` inside the session.